**All-slides checklist in fsi-strip-profile**

The fsi-strip-profile skill in the investment-banking plugin of Anthropic's anthropics/financial-services repository sets seven checks for every slide of a company profile. Text must not overflow or be cut off. Fonts and colors stay consistent throughout, and charts must render correctly. All data is actual data, with no placeholder text. Amounts use one scale, $mm or $bn, not a mix. Sources are cited, and the result must reach investment banking quality, which the checklist calls the "GS/MS/JPM standard".